Applying the Windows fix that makes a Stop hook use Git Bash explicitly starts with finding the right file in the plugin cache. For the Ralph Loop plugin, the README points under `~/.claude/plugins/cache/`, into `claude-plugins-official`, and then into a folder called `ralph-wiggum`. The full path that it states for this Claude Code plugin is `~/.claude/plugins/cache/claude-plugins-official/ralph-wiggum/<hash>/hooks/hooks.json`.